A simple maintenance request from a resident might send a property manager to check for duplicate tickets, look through maintenance history, and coordinate vendor schedules. With thousands of such interactions each month, fast answers alone are not enough: managers also have to record every interaction in detail, understand complex residential histories, and decide quickly on maintenance dispatch. This account of the job comes from Anthropic's case study of AppFolio, a real estate software company that uses Claude.